**Q: Where does the corporate-legal board-minutes skill get its information about our board and how we write minutes?**

It reads the `## Board & Secretary` section of the practice profile at `~/.claude/plugins/config/claude-for-legal/corporate-legal/CLAUDE.md`. The board-minutes skill, which ships in the corporate-legal plugin of Anthropic's claude-for-legal repository, loads four things from that section. The first is the minutes format, which is long-form narrative, action minutes or hybrid. The second is the minutes template extracted from your seed documents, covering structure, resolution language and header format. It also loads the board composition and committees, and finally what written consents are used for at your company along with any limits on them.